**Checking whether a TCGA cohort can be analyzed in Claude**

A researcher planning a pathology analysis can check their TCGA cohort against this set of 26: TCGA_ACC, TCGA_BLCA, TCGA_BRCA, TCGA_CESC, TCGA_CHOL, TCGA_COAD, TCGA_DLBC, TCGA_ESCA, TCGA_HNSC, TCGA_KICH, TCGA_KIRC, TCGA_KIRP, TCGA_LIHC, TCGA_LUAD, TCGA_LUSC, TCGA_MESO, TCGA_OV, TCGA_PAAD, TCGA_PRAD, TCGA_READ, TCGA_SARC, TCGA_STAD, TCGA_THCA, TCGA_THYM, TCGA_UCEC, TCGA_UCS. For any cohort named here, the H&E slide features are available in Claude from Pathology Explorer, the Owkin AI agent behind the Owkin connector.